**Installing a drafted design system, and the key that limits it**

After Claude drafts a design system (a brand's colors, type, logos, and rules), a user of Claude Desktop on third-party (3P) 20.10192.0 or later can often add it to the computer in one click, because Claude can supply it as a single file with a **Save plugin** button. Creation can also begin in **Settings > Design systems** by clicking **New design system** and selecting **Using Claude**. Without the button, adding the drafted folder is the route to take. Neither shortcut is offered under this administrator setting for `userPluginUploadsEnabled`:

```json
{
  "userPluginUploadsEnabled": false
}
```